**Q: A new model tops the public scores. That means it's better for my lab's work, doesn't it?**

Not necessarily. New models come out often, and their public scores say little about your own work. "Set benchmarks for the progress that matters to you", part of the Claude Academy course AI Fluency for Scientists (beta), has you build your own five-task benchmark: a repeatable way to measure whether AI is getting better at the tasks you care about. You also decide in advance what you will do when it does improve. With the benchmark in place, you can tell in minutes whether a newly released model is better at your work.